**Questions and answers about the Extend plugin for Claude**

*What is Extend, and where is it listed?*
It is a plugin listed in the Claude marketplace under the tagline "Turn documents into structured data". Its listing says that users can parse, extract, classify and split documents from chat.

*Can it help with a file that contains several documents?*
According to the listing, it can break bundles into separate documents. The listing also says that it can identify document types.

*Does it only take data out of documents?*
No. Filling PDF forms is among the capabilities that the listing names.

*Which tools stop a run?*
A run is one execution of a job such as classification or extraction. The plugin includes four cancel tools: `cancel_classify_run`, `cancel_extract_run`, `cancel_split_run` and `cancel_workflow_run`.

*Which tools remove a run or a file?*
Deletion has tools separate from cancellation. The run deletion tools are `delete_classify_run`, `delete_edit_run`, `delete_extract_run`, `delete_parse_run`, `delete_split_run` and `delete_workflow_run`. Files have their own tool, `delete_file`.

*Does the plugin have webhook tools?*
Yes, it includes four, which treat endpoints and subscriptions as separate objects. The creation tools are `create_webhook_endpoint` and `create_webhook_subscription`. Their counterparts for removal are `delete_webhook_endpoint` and `delete_webhook_subscription`.